A hobbyist is experimenting from a terminal with an Anthropic API key. The code execution tool generated a file during a Claude API request, and she wants to check its content quickly without writing a program or installing a library.

One curl command to the Claude API's Download File endpoint does it. She sets `FILE_ID` to the ID of the file and `ANTHROPIC_API_KEY` to her key, then runs:

```bash
curl https://api.anthropic.com/v1/files/$FILE_ID/content \
    -H 'anthropic-version: 2026-10-21' \
    -H "Authorization: Bearer $ANTHROPIC_API_KEY"
```

The request is a GET to `/v1/files/{file_id}/content` on `api.anthropic.com`. The key travels as a bearer token in the `Authorization` header, and `anthropic-version` is set to `2026-10-21`. The command works only for files that a tool generated; a file with `downloadable: false` gets status 400 and the code `file_not_downloadable`.